Handwriting, tables and printed text are the three kinds of content that Claude can put through AI-OCR (optical character recognition) with one document management plugin from the Claude marketplace. The same plugin has Claude bring documents in, classify them and look after their versions. The listing that offers import, classification, AI-OCR and version management together is the one for PaperOffice.